**Q: I ran a Python agent with `permission_mode="plan"` and expected the plan in one predictable spot. Where should my code look for it?**

Look in three places. Plan mode in the Claude Agent SDK has the agent draft an execution plan without performing actions. The Claude Cookbook "chief of staff agent" notebook (published September 12, 2025) notes that an agent may output that plan as direct text, through the Write tool, or into Claude's internal plan directory. It therefore defines one Python helper for each:

- `extract_plan_from_messages` searches the streamed message text.
- `extract_plan_from_write_tool` searches captured Write tool calls.
- `extract_plan_from_claude_dir` searches `~/.claude/plans`.

The notebook also cautioned that plan mode still needed to be fully adapted for headless SDK applications, because the agent tries to call `ExitPlanMode()`, a tool that is only relevant in interactive mode.